**Moving from raw HTTP to the Anthropic Python SDK: where does my mid-stream error handling go?**

*My old parser watched for `event: error` in Claude's Messages stream, such as `overloaded_error` under load. What's the equivalent now?*

Put it around the code that reads the stream. When you stream Messages through an Anthropic SDK, the `error` event is not delivered to your application. The SDK ends the stream, and whatever code is consuming it gets an error instead. In this Python example, that code is the `for` loop:

```python
import anthropic

client = anthropic.Anthropic()

with client.messages.stream(
    model="claude-opus-5-6",
    messages=[{"role": "user", "content": "Hello"}],
    max_tokens=256,
) as stream:
    for text in stream.text_stream:  # a stream error surfaces here
        print(text, end="", flush=True)
```

Don't port the branch that compares an event's type to `error`, since it would never match. That check is needed only in a direct API integration that parses the server-sent events itself.